The publishing proof requirement for a Sign in with Claude OAuth app (beta) covers the homepage's domain and nothing else. Redirect URIs, the addresses where the browser lands after sign-in, may be on a different domain, for example one that belongs to an authentication vendor. Register every redirect URI you need before publishing, since a non-local URI added to a live app must be on a proven domain.